Choosing between a 30,000-token and a 50,000-token clearing threshold is easier with a preview of the resulting prompt size. For context editing, the Claude API beta that clears old conversation content server-side, the token counting endpoint provides that preview because it accepts a `context_management` configuration. A Python developer passes the conversation, the candidate edits and the beta header to `client.beta.messages.count_tokens`.

```python
response = client.beta.messages.count_tokens(
    model="claude-opus-5-6",
    messages=[{"role": "user", "content": "Continue our conversation..."}],
    betas=["context-management-2025-06-27"],
    context_management={
        "edits": [
            {
                "type": "clear_tool_uses_20250919",
                "trigger": {"type": "input_tokens", "value": 30000},
                "keep": {"type": "tool_uses", "value": 5},
            }
        ]
    },
)
```